**Q:** My function works but it's a nested mess. I've heard the PR Review Toolkit's code-simplifier cleans code up while keeping what it does the same. Is that so?

**A:** Yes. The README of Anthropic's PR Review Toolkit plugin says that `code-simplifier` "preserves functionality while improving code structure and maintainability." The agent analyzes code clarity and readability, unnecessary complexity and nesting, redundant code and abstractions, consistency with project standards, and overly compact or clever code. It is meant for use after writing or modifying code, after passing code review, or when code works but feels complex, which describes your function. Prompts such as these trigger it:

```
"Simplify this code"
"Make this clearer"
"Refine this implementation"
```